**Briefing: project tags for Claude Enterprise spend reporting**

**What was announced.** Anthropic's Claude changelog introduced project tags on November 6, 2026, as a beta feature for Claude Enterprise accounts. A project tag is a label attached to a Claude project that carries one of the organization's own codes. With tags in place, an organization can see most project spend grouped by tag. The entry says most rather than all project spend.

**What it is for.** Finance teams track costs against identifiers they already have, and project tags let Claude Enterprise report spend against those same identifiers. Anthropic gives two examples of such codes: a charge code and a client-matter number.

**Where the figures appear.** The grouped view is under Usage > Spend by project. The illustration in the announcement shows spend by project grouped by a tag named `cost_code`, with each cost code listed beside its share of spend.

**Who had access at announcement.** As of November 6, 2026, project tags were in beta and already on for eligible organizations. Some organizations were left out at that time, including those with any of the following:

- a HIPAA configuration
- customer-managed keys
- zero or minimal data retention
- data stored outside the US

Anthropic introduced this list with the word "including," so it names some of the excluded cases and may not name all of them. Anthropic also described these organizations as "currently" left out, which ties the exclusions to the state of the beta on that date.